**Our wrapper library catches the preserved-thinking 400, strips the thinking and retries quietly. Users never see an error, which seems friendly. Any objection?**

The silence is the problem. That Claude API 400 tells the caller that the conversation before a replayed thinking block was edited. If your wrapper swallows it without a trace, users lose the earlier reasoning and get no signal that there is an edit to find. A library, proxy or gateway should not hide the error. If your code does catch it, strip thinking and retry on the caller's behalf, have it log that it did so.